**Questions and answers on ARAG Spain Insurance Products**

*What is it, and who runs it?*
It is a connector offered in the Claude marketplace. Users turn to it to discover which of ARAG's insurance products in Spain may fit their needs and to have the protection explained in plain language. The publisher and operator is InfiniteWatch, acting with ARAG's authorisation.

*What does ARAG Home Rental include?*
This product for residential landlords pairs unpaid-rent protection with legal assistance. The assistance applies to tenancy disputes, claims for property damage, repair and maintenance services, neighbours, owners' associations and other landlord-related issues.

*Is that list the full statement of cover?*
No. The General and Particular Conditions govern the product's cover, its limits, its deductibles and its exclusions.

*In which languages is the approved material available?*
The approved product sources come in Spanish, Catalan and English. Support for another compatible language is possible but conditional: the responses have to remain grounded in documentation that ARAG has approved.

*Which tools does the connector give Claude?*
There are four, named `calculate_rental_price`, `get_arag_contact_details`, `get_rental_product_information` and `record_ui_action`.

*How is it added?*
Its marketplace page carries an "Add to Claude" link, which opens in a new tab.